`url_not_accessible`, `too_many_requests`, `max_uses_exceeded` and `unavailable` are the operational error codes of the Claude API's web fetch tool. `url_not_accessible` means the content could not be fetched because of an HTTP error. `too_many_requests` signals an exceeded rate limit. `max_uses_exceeded` reports that the maximum number of web fetch uses was passed. `unavailable` stands for an internal error. Each one appears as the `error_code` in a `web_fetch_tool_result_error`, delivered in a 200 response.